Yusuf, a QA engineer, has drafted instructions for how Claude should write bug reports. He is stuck on the header at the top of the file, unsure how many settings he must fill in and whether "Bug Report Writer" is an acceptable identifier.

According to the README of the anthropics/skills repository, the YAML frontmatter of a `SKILL.md` file, the file that defines a skill for Claude, requires only two fields. The `name` field is a unique identifier for the skill, written in lowercase with hyphens for spaces. The `description` field is a complete description of what the skill does and when to use it.

His title therefore has to be rewritten in lowercase with hyphens, and his description should cover both purpose and timing:

```markdown
---
name: bug-report-writer
description: Writes bug reports in the team's format. Use when reporting a software defect.
---
```

His instructions follow as markdown below the frontmatter.